In the `anthropic` gem, `Anthropic::VertexClient` serves one platform: Claude Models on Google Cloud (Google managed). It requires the `googleauth` gem, so a Ruby application that uses it needs that dependency too. The Anthropic Ruby SDK also has a second Google Cloud class, the beta `Anthropic::GoogleCloudClient`, but that one is for the Anthropic managed offering.